**Roster-uniform rule for `model.inference_geo`**

An agent in Claude Managed Agents (beta) can carry `model.inference_geo`, which pins the geography where its inference runs. In a multiagent session, where a coordinator agent delegates to the agents in its roster, that field is judged across the whole group. Two arrangements are accepted: the coordinator and every roster member hold one identical value, or none of them sets the field. A pinned coordinator paired with an unpinned worker fits neither arrangement and gets a 400 validation error.